**Q: Can I see a minimal Python script that calls Claude from an Azure VM using its managed identity?**

The Anthropic Python SDK does this with `WorkloadIdentityCredentials`, its class for Workload Identity Federation. Pass a function that returns the Microsoft Entra token string, along with your Anthropic IDs:

```python
import os

import anthropic
import requests
from anthropic import WorkloadIdentityCredentials


def fetch_entra_token() -> str:
    response = requests.get(
        "http://169.254.169.254/metadata/identity/oauth2/token",
        headers={"Metadata": "true"},
        params={"api-version": "2018-02-01", "resource": "api://<APP_ID>"},
        timeout=5,
    )
    response.raise_for_status()
    return response.json()["access_token"]


client = anthropic.Anthropic(
    credentials=WorkloadIdentityCredentials(
        identity_token_provider=fetch_entra_token,
        federation_rule_id=os.environ["ANTHROPIC_FEDERATION_RULE_ID"],
        organization_id=os.environ["ANTHROPIC_ORGANIZATION_ID"],
        service_account_id=os.environ["ANTHROPIC_SERVICE_ACCOUNT_ID"],
        workspace_id=os.environ.get("ANTHROPIC_WORKSPACE_ID"),
    ),
)

message = client.messages.create(
    model="claude-opus-5-6",
    max_tokens=1024,
    messages=[{"role": "user", "content": "Hello from Azure"}],
)
print(next(block.text for block in message.content if block.type == "text"))
```

`<APP_ID>` is the audience app registration's client ID. The SDK handles the exchange and refresh. This fetch suits VMs and VM Scale Sets only; App Service, Functions and Container Apps use `IDENTITY_ENDPOINT`.